**Now / Next / Later, as roadmap-update defines it**

Now/Next/Later is a roadmap format that the roadmap-update skill in Anthropic's Product Management plugin defines in three horizons:

- **Now** (current sprint or month): committed work with high confidence in scope and timeline, which the team is actively building.
- **Next** (next 1-3 months): planned work, scoped and prioritized but not yet started, with good confidence in what and less in exactly when.
- **Later** (3-6+ months): directional strategic bets and opportunities whose scope and timing are flexible.